Preparing a slide, Marcus copies a large number from his analytics connector's page in the Claude developer portal and labels it "monthly users." A colleague points out that it looks too high for that.

The figure is **Tool calls (30d)**, a beta metric for servers published in the Claude directory. It's the number of `tools/call` requests Anthropic received for the server in the last 30 days. It counts requests, not users, so retries are included, and so are requests turned away for authentication problems. Protocol messages such as `initialize` and `tools/list` aren't counted. Marcus should relabel the number as tool call requests. For a count of people's accounts, the **Used a tool** card gives distinct Claude accounts that made at least one tool call.